**Q: Does related-skills-surfacer have to end with the same five next-step options every time?**

No. The related-skills-surfacer skill in the claude-for-legal legal-builder-hub plugin tells Claude to close with the next-steps decision tree from the `## Outputs` section of CLAUDE.md, customized to what the skill just produced. The five default branches are draft the X, escalate, get more facts, watch and wait, and something else. The skill describes them as "a starting point, not a lock-in," so Claude is told to adapt the options to the result. The choice among them belongs to the user: "The tree is the output; the lawyer picks."